**Reference card: plain strings and `anthropic.String` in Managed Agents vault params (Go)**

Fields that share a name do not always take the same form across the Go SDK's vault structs for Claude Managed Agents. A vault stores credentials for MCP servers, and its calls live under `client.Beta.Vaults`. Code that is copied from a create call into an update call needs these differences applied.

| Struct | Field | Form |
|---|---|---|
| `BetaVaultNewParams` | `DisplayName` | plain string |
| `BetaVaultNewParams` | `Metadata` | `map[string]string` |
| `BetaVaultCredentialNewParams` | `DisplayName` | `anthropic.String(...)` |
| `BetaManagedAgentsMCPOAuthCreateParams` | `AccessToken` | plain string |
| `BetaManagedAgentsMCPOAuthUpdateParams` | `AccessToken` | `anthropic.String(...)` |
| `BetaManagedAgentsMCPOAuthRefreshParams` | `TokenEndpoint`, `ClientID`, `RefreshToken` | plain strings |
| `BetaManagedAgentsMCPOAuthRefreshParams` | `Scope` | `anthropic.String(...)` |
| `BetaManagedAgentsMCPOAuthRefreshUpdateParams` | `RefreshToken` | `anthropic.String(...)` |

`ExpiresAt` uses `anthropic.Time(...)` on both create and update.

Creating a vault needs no wrappers:

```go
vault, err := client.Beta.Vaults.New(ctx, anthropic.BetaVaultNewParams{
    DisplayName: "Alice",
    Metadata:    map[string]string{"external_user_id": "usr_abc123"},
})
```

In the create-time `Refresh` block, a scope is written as `anthropic.String("channels:read chat:write")`. The client secret is set one level down, in the `TokenEndpointAuth` field:

```go
TokenEndpointAuth: anthropic.BetaManagedAgentsMCPOAuthRefreshParamsTokenEndpointAuthUnion{
    OfClientSecretPost: &anthropic.BetaManagedAgentsTokenEndpointAuthPostParam{
        ClientSecret: "abc123...",
    },
},
```

Rotation, for example after a token refresh, changes both the struct types and the place of the IDs. The method is `client.Beta.Vaults.Credentials.Update(ctx, credential.ID, anthropic.BetaVaultCredentialUpdateParams{...})`. Inside the params, `VaultID: vault.ID` names the vault, and `Auth` is an `anthropic.BetaVaultCredentialUpdateParamsAuthUnion` whose `OfMCPOAuth` points to the update struct. `Credentials.New`, by contrast, takes the vault ID positionally.